**Guardrails for non-promptable offerings on Claude Platform**

Guardrails are how your product enforces a limit on the instructions that your own customers (end customers) give Claude, on the output they get back, or on both. An offering on Claude Platform counts as non-promptable only when your product enforces its limit this way. A system prompt alone isn't enough. If end customers can type their own requests, the instructions are open-ended even when your product adds a system prompt. The classification matters when you offer end customers Enterprise Frontier Safeguards (EFS) or, on certain models, zero data retention (ZDR).